"Organizations with restricted changes" is the Claude Tag API's term for organizations that can't add or update domain entries. A domain entry is a rule in a Claude Tag Bundle that allows or blocks Claude's network requests to the hosts it names. Organizations that store data outside the US are among those in this group. The restriction applies within an API that is in beta and already limited to Claude Enterprise organizations.